**`tool_result` in Claude Code when a tool returns `structuredContent`**

`tool_result` is what Claude receives after a tool call, and in Claude Code it can be read in the `stream-json` output. When an MCP tool returns a `structuredContent` object, as the quickstart's `roll_dice` tool does once its MCP App is added, the `tool_result` holds that JSON object as a string rather than the tool's `content` text. For three twenty-sided dice it looks like this:

```text
{"sides":20,"count":3,"rolls":[7,11,12],"total":30}
```